To find out whether an advisor call ran up against its output limit in the Claude API's beta advisor tool, look at the advisor result block. A call whose thinking and text together hit the per-call cap, set by `max_tokens` in the tool definition, is marked there with this value:

```json
"stop_reason": "max_tokens"
```

The executor model, which does most of the generation and consults the advisor for planning, learns of the cutoff through a truncation note added to the end of the advice it sees.